"Prompt caching through the Claude API" is a Claude Cookbook tutorial, published August 14, 2024, that ran its examples on `claude-sonnet-4-5` with the Anthropic Python SDK. Its multi-turn example holds a four-turn conversation about Pride and Prejudice. Prompt caching stores prompt context for reuse. Here the book, about 187,000 tokens long, goes into a cached system prompt, and a second `cache_control` marker (a cache breakpoint) is placed on the newest user message each turn.

```python
response = client.messages.create(
    model="claude-sonnet-4-5",
    max_tokens=300,
    system=[
        {"type": "text", "text": system_message, "cache_control": {"type": "ephemeral"}},
    ],
    messages=conversation_history.get_turns(),
)
```

In this call, `system_message` contains the book and `get_turns()` marks the last user turn.